Can the request that continues a paused Claude turn differ from the one that started it? The answer depends on the field, and it should be looked up rather than assumed. When a response stops at `max_tokens` or the server timeout with an `available` token in `stop_details.resumption`, the next request belongs to the same turn. Which fields may change across those requests is specified by the request rules of Resumable Messages, the Claude API beta with the header `resumption-2026-10-08`. The same rules and limits also cover the token's lifetime and size.